To have Claude Opus 4.6 reason about a tool's output before its next step, a developer on the Claude API should choose adaptive thinking rather than a fixed budget:

```json
{
  "thinking": {"type": "adaptive"}
}
```

The alternative, extended thinking with `budget_tokens`, is deprecated but supported on `claude-opus-4-6`. It can't deliver thinking after tool results there, because that depends on a beta this model ignores: `interleaved-thinking-2025-05-14`. On certain other models, that beta does add thinking after tool results.